**The same welcome question after every sign-in**

Marcus, a logistics planner, complains that Claude asks about his job every time he signs in to his Windows virtual desktop, then opens another setup task.

In Claude Desktop 20.3155.0 or later on third-party (3P), this can happen after each reset of a desktop that doesn't keep the user's data. The app can ask again what kind of work the user does, and Claude can then start the guided setup again as a new task.

The app doesn't ask in two cases:

* Windows signed the user in with a temporary profile.
* Windows created the profile folder less than a day ago, and the desktop is a remote session, runs multi-session Windows, or has a profile tool such as Citrix Profile Management.

His administrator should keep his whole Windows profile, including `%LOCALAPPDATA%`, between sign-ins.